A chiropractic office keeps a set of prewritten texts in GoHighLevel. Hannah, new at the front desk, needs to send the appointment follow-up to one patient, but she does not know which saved text to pick or how it will read with the patient's details filled in.

MakeBox's Conversations & SMS for GoHighLevel plugin has a skill called `use-message-templates` for this. It finds a saved GoHighLevel SMS or email template, fills it with the details of one customer, shows the result and sends it after approval. Its description also says to use it when someone asks which SMS templates or snippets they have. Hannah can ask Claude for the office's templates, choose the follow-up, read the filled-in version, and approve it.